While reviewing logs for an inventory assistant, an engineer notices something odd in responses from Claude Sonnet 5.5. Blocks meant to hold the model's reasoning are present, yet their text is blank. She suspects a bug in her parser, and she wonders whether blank reasoning is at least free.

Her parser is fine. With extended thinking on Claude Sonnet 5.5 (`claude-sonnet-5-5`), the `thinking` parameter has a `display` setting that defaults to `"omitted"`. Under that default the API returns `thinking` blocks with empty text. Each block still comes with its signature, and she is still billed for the thinking tokens, so hiding the text does not remove the charge.

If she wants readable content in `block.thinking` in the Anthropic Python SDK, she changes the setting so that the API returns a summary of Claude's thinking:

```python
thinking={"type": "adaptive", "display": "summarized"}
```